`/compact` is the Claude Code command that replaces the conversation with a shorter summary. Lydia Hallie's August 2026 article on Claude Code sessions recommends running it before taking a break from the keyboard. The prompt cache, which is the server's stored state for the start of a request it has just seen, expires after an hour on a subscription. Summarizing a conversation is much cheaper while that conversation is still cached, so the timing matters.